A sales rep who keeps leads and deals in Salesforce, HubSpot, Pipedrive, Close, Zoho CRM, Follow Up Boss or LeadConnector can work those records from Claude by way of Zapier. These seven customer relationship management (CRM) tools are the ones named for lead and deal work in the Claude marketplace listing of the plugin that does this, which is called Zapier for Sales.